On a Windows PC, keep the CLI sign-in and your code on the same side: when the sign-in was made in Windows Subsystem for Linux (WSL), the code should execute there too in order to locate it. Getting the Claude Platform CLI into WSL takes one curl command, which works equally on Linux and macOS. It installs `ant`, used with Claude Managed Agents (beta):

```bash
curl -fsSL https://platform.claude.com/install/ant.sh | sh
```